**Q: I'm new to Snowflake's SQL API v2 and dates confuse me. What do I send when a bound parameter is a date or timestamp, and can I avoid the epoch arithmetic?**

The unit depends on the binding type. According to the snowflake-api skill's reference in Anthropic's claude-tag-plugins repository, a `DATE` binding is milliseconds since epoch, sent as a string. `TIME`, `TIMESTAMP_LTZ` and `TIMESTAMP_NTZ` bindings are nanoseconds since epoch, also as a string. `TIMESTAMP_TZ` combines two parts separated by a space: `"<nanoseconds-since-epoch> <offset-minutes>"`.

You can avoid the arithmetic. To bind a human-readable date or time literal, give the binding the type `TEXT` and let Snowflake auto-detect the format.